Configuring the Zoom Video SDK for Linux to work with PulseAudio takes one small file. In the Zoom plugin for Claude, from the anthropics/knowledge-work-plugins repository, the video-sdk skill sets `system.audio.type=default` under a `[General]` heading, after making sure that the `~/.config` directory exists:

```bash
mkdir -p ~/.config
cat > ~/.config/zoomus.conf << 'CONFIG'
[General]
system.audio.type=default
CONFIG
```

The file that receives this setting is `~/.config/zoomus.conf`.